Hannah maintains a volunteer scheduling app written in JavaScript that has been running for a while. She wants to bring Convex into it without starting over, and she has three open questions: what to install, how to hook up the front end in her framework, and how to handle user sign-in.

The Convex connector for Claude has a tool for this case, `add_convex_to_existing_project`. Its output lines up with her questions. It returns installation instructions, framework-specific client wiring (how to connect the app's client code to Convex in a given framework), and authentication guidance. It differs from `start_convex_app`, which is for new apps and returns a scaffold command. The connector's tools do not modify projects, so Hannah makes the changes to her codebase herself.